**First plugin for Claude Code here, with only a handful of slash commands so far. Am I right that I can drop them all in one folder and sort things out later?**

Yes. The `component-patterns.md` reference in the plugin-dev plugin's plugin-structure skill puts it as "Start simple": use a flat structure, meaning a single directory, and reorganize when needed. A flat command folder from that reference looks like this:

```
commands/
├── build.md
├── test.md
├── deploy.md
├── review.md
└── docs.md
```

Two more organization recommendations come with it. Group related items, so that components which belong together are kept together. Separate concerns, which the reference explains as not mixing unrelated functionality.